An API-gateway vendor, already verified for Claude Mythos 5.1, is adding a lightweight feature that drafts changelog entries. The developer wants lower per-token prices and more recent knowledge than June 2026, without giving up room for long inputs.

Claude Opus 5.6 and Claude Sonnet 5.6 meet both wishes:

| Model | Input / output per MTok | Reliable knowledge cutoff | Default effort |
| :-- | :-- | :-- | :-- |
| Claude Mythos 5.1 | $10 / $50 | June 2026 | `high` |
| Claude Opus 5.6 | $4 / $20 | October 2026 | `medium` |
| Claude Sonnet 5.6 | $2 / $10 | October 2026 | `medium` |

MTok means a million tokens, and the cutoff is the date through which a model's knowledge is most extensive and reliable. All three share a 1M-token context window and 128K max output on the synchronous Messages API.

Effort steers how much the model thinks. Requests that leave it unset on the Claude API go from `high` to `medium` after the switch.